Anonymous objects offer a compact way to spell out schema properties in C# for Claude's structured outputs (responses that match a JSON schema sent in the request). Serializing one yields the `JsonElement` stored under the `"properties"` key, and serializing a string array yields the one under `"required"`.

```csharp
var properties = JsonSerializer.SerializeToElement(
    new { name = new { type = "string" }, demo_requested = new { type = "boolean" } });
var required = JsonSerializer.SerializeToElement(
    new[] { "name", "demo_requested" });
```

These elements go into a `Dictionary<string, JsonElement>` with one entry per JSON Schema keyword. The Claude C# SDK takes that dictionary as the `Schema` of a `JsonOutputFormat`.